"Instructions too verbose" and "Instructions buried" are two common causes that Anthropic's "The Complete Guide to Building Skills for Claude" gives for a skill that loads but whose instructions Claude doesn't follow. For verbosity, the guide says to keep instructions concise, use bullet points and numbered lists, and move detailed reference to separate files. For buried instructions, it says to put critical ones at the top, use `## Important` or `## Critical` headers, and repeat key points if needed.